**How can I tell that my API key created a plugin version?**

I'm new to the Plugins API on Claude Platform. After a failed upload I see a fresh version on the plugin, but a coworker uploads to it too. Which field says who made it?

**Answer:** Look at `created_by`. A plugin or a version counts as yours when its `created_by` is an `api_actor` whose `api_key_id` matches the ID of your key.

To learn that ID, read something you uploaded earlier with the same key and take the `api_key_id` from its `created_by`. Then compare it with the version in question. If your coworker or other runs use that same key, the ID alone cannot separate the uploads, so compare the version's `release_notes` with what you sent as well.